**Reading a telemetry destination's workspace list with AWS credentials**

An AWS access key ID, secret access key and session token authenticate the request for a telemetry destination's workspace list when it goes through Claude Platform on AWS. curl signs it using `--aws-sigv4` with the value `aws:amz:$AWS_REGION:aws-external-anthropic`:

```bash
curl https://aws-external-anthropic.$AWS_REGION.api.aws/v1/organizations/telemetry_destinations/$DESTINATION_ID/workspaces \
    -H 'anthropic-version: 2026-10-21' \
    --aws-sigv4 "aws:amz:$AWS_REGION:aws-external-anthropic" \
    --user "$AWS_ACCESS_KEY_ID:$AWS_SECRET_ACCESS_KEY" \
    -H "x-amz-security-token: $AWS_SESSION_TOKEN" \
    -H "anthropic-workspace-id: $ANTHROPIC_AWS_WORKSPACE_ID"
```

`$DESTINATION_ID` holds the destination's `tdst_...` ID. This is the AWS form of List Telemetry Destination Workspaces.